A developer supporting a treasury team needs to isolate money leaving one wallet in native ETH and isn't sure how to phrase the request. The tres-rollup-rules skill in the TRES Finance plugin for Claude Code lists verified filter names for the GraphQL `subTransaction` query and says to use them exactly:

- Wallet: `belongsTo_In: [ID]`, which is an array even for one id.
- Asset: `asset_In: [ID]`, an array of asset keys such as `["ethereum_native"]`.
- Asset class: `asset_AssetClass_In: [ID]`.
- Direction: `balanceFactor: Float`, where `-1` means OUTFLOW and `1` means INFLOW.

For this request, the developer wraps the single wallet id in an array for `belongsTo_In`, passes `["ethereum_native"]` to `asset_In`, and sets `balanceFactor` to `-1`. To look at a whole class such as USDC, which can span many keys, `asset_AssetClass_In` is the filter to use.